**Suggested prompts in the Claude Code VS Code extension**

Suggested prompts are a chat panel feature of the Claude Code VS Code extension. Once Claude has replied, the panel can show a proposed next prompt as gray italic text inside the empty prompt box. Pressing `Tab` accepts the suggestion, and you then send it as a message. Every suggestion is produced by a short background request, and that request counts toward your plan's usage limits or your API costs.